**An endpoint security alert when Claude Code starts on a Linux host**

An administrator of hosts for Claude Desktop SSH remote sessions may find that an endpoint security tool reports a write by Claude Code at startup. On Linux hosts and in WSL, with Claude Code 2.1.345 or later and Claude Desktop 19.28495.1 or later, Claude Code can remove the inference credential from its environment by writing to its own `/proc/self/mem`. Only some tools report it, and a refusal by the tool doesn't stop the session from starting.